**Q: I assumed every widget in the email-agent demo needs its own copy of the data. If I want both a chart and a table of my expenses, do I define two states?**

No, one state is enough. The UI State and Components Specification for the email-agent demo in anthropics/claude-agent-sdk-demos names reusability as a design goal: multiple components can render the same UI state in different ways. UI state is the persistent, structured data, and components are the React views of it in the chat interface. The specification's architecture shows a chart, a table and a timeline all reading from one UI state in the database. For your case, keep the expenses in a single state and write two components that each present it their own way.